For a tabletop-game narrator, the goal is text that appears word by word while Claude Opus 5.6 also rolls dice through a tool. The developer assumes live output forces them to hand-write the cycle of calling Claude, running tools and sending results back.

The Claude API's Python SDK offers two ways to stream with tools, and that assumption overlooks the first. The tool runner, a helper in the beta namespace that runs tools between turns, supports streaming: call `client.beta.messages.tool_runner(..., stream=True)` and each turn arrives as a stream of events. The second way is a manual loop around `client.messages.stream(model="claude-opus-5-6", max_tokens=64000, tools=tools, messages=messages)`, where the application handles tool calls itself.

The manual loop is meant only for code that does not use the tool runner and needs per-token streaming with tools. A narrator built on the tool runner just adds `stream=True`.